Before an SEO outcome report is created, there can be differences between authorized Search Console clicks, analytics sessions and business conversion events that call for an explanation. SEO here means search engine optimization. Automations.app's Search Console Skills plugin, available in the Claude marketplace, assigns the task of explaining those differences to a skill called `sc-click-session-reconciliation`.